**I'm wiring up tests for a definition-based Claude moderator. What gets sent to the API, and what shape should I assert on?**

Anthropic's Python function `moderate_message_with_definitions` sends a single user message through `client.messages.create`, with `model="claude-haiku-4-5-20251001"` (Haiku is chosen for lower costs) and `max_tokens=200`. It returns a three-item tuple: `contains_violation, violated_categories, explanation`. For a message with no violation, assert that the second item is `[]` and the third is `None`. Below, `client` is your Claude Python SDK client and `assessment_prompt` contains the message, categories and definitions.

```python
response = client.messages.create(
    model="claude-haiku-4-5-20251001",
    max_tokens=200,
    messages=[{"role": "user", "content": assessment_prompt}],
)
text_block = next(block for block in response.content if block.type == "text")
assessment = json.loads(text_block.text)

contains_violation = assessment["violation"]
violated_categories = assessment.get("categories", []) if contains_violation else []
explanation = assessment.get("explanation") if contains_violation else None

return contains_violation, violated_categories, explanation
```